Four conclusions are permanently off the table when Claude builds a patent claim chart or civil element chart with Anthropic's claude-for-legal repository: infringement, non-infringement, liability and non-liability. The rule that none of them is ever reached heads the list of limits in the `/claim-chart` skill of the `litigation-legal` plugin, under the statement "It does not conclude."